**SEP-2567 and the status of stateless mode**

SEP-2567 (created 2026-03-11) is the Model Context Protocol (MCP) proposal that removes protocol-level sessions. For servers that speak the new protocol version it introduces, it makes stateless mode the only option. Stateless mode is the existing SDK behavior in which no session ID is generated, such as `stateless_http=True` in the Python SDK. The rule is tied to the protocol version: servers that still rely on session-scoped state stay on the older version until they have migrated to explicit handles. SEP-2567 records the design as accepted, and the current MCP specification holds the authoritative requirements.